# Design Note: Moving Channels from the Earlier Claude in Slack to Claude Tag

**Context.** The earlier Claude in Slack, labeled Legacy, is retired. Any channel still set to **Legacy (disabled)** answers a mention with a notice or no reply, so remaining channels need to move to Claude Tag, the second generation of the app.

**The switch.** For each channel, an admin opens its page under **Claude's access > Channels**, goes to the **Advanced** tab, and sets **Claude Tag version** to **New**.

**Identity.** Plan access around the agent identity, the service accounts that Claude acts with. It has three parts:

- the Claude app, in Slack
- the Claude GitHub App, on code
- credentials that an admin provisions, for every other tool

For each tool beyond Slack and code that a channel relies on, the plan should name the admin who provisions its credential.

**Environment.** A session runs in an environment, a sandboxed compute configuration that includes a network access setting. An environment set for a channel must be scoped to the organization. One scoped to an individual account does not qualify.

**New behavior to announce.** Legacy had no memory and did no proactive work. Claude Tag keeps memory per channel and shares workspace notes from public channels. It also works proactively, through channel watching and through routines, which are scheduled or run-once tasks such as a daily digest. Channel members who used the earlier app have seen neither capability, so the rollout message should describe both.